"How do I let Claude file a report with our inspection service without losing its read access?" The question comes from a developer at a property-management firm, whose Slack rule for that host permits only `GET`, `HEAD`, and `OPTIONS`.

The rule is an allow domain entry in a Claude Tag Bundle, managed through the Claude Tag API (beta, Claude Enterprise organizations only, beta header `experimental-claude-tag-2026-10-21`). In an update, every list sent replaces the stored one, so sending only `POST` would drop the three read methods. The developer must resend all four. With the Python SDK:

```python
client = anthropic.Anthropic()

domain = client.beta.organization.claude_tag.bundles.domains.update(
    "apr_01Tk7mWb4XcQ9dF2yLs8Vn3e",
    bundle_id="capp_011CZkZjLP1cWxj5EtMmdgbq",
    match={"methods": ["GET", "HEAD", "OPTIONS", "POST"]},
)

print(domain.match.methods)
```

The request omits `hosts`, so the stored hosts stay as they were. Printing `domain.match.methods` shows the resulting method list.